**GitHub file copies in a Cowork project: removal and return**

GitHub file copies in a Cowork project depend on your access to the repository. They are removed if you disconnect GitHub, if your organization turns it off, or if your GitHub account can no longer open the repository. The removal happens the next time you open the project's page or Claude starts work in the project. Once Claude can open the repository with your account again, they return. If Claude Desktop can't reach GitHub, or its sign-in there has ended, they stay. This concerns organizations that deploy Claude Desktop with their own model provider and have set up the GitHub connector.